In the config file of a podcast-booking assistant written in Go sits a short roster of substitute models, added long ago and sent with every request. The developer updates the primary model to `claude-opus-5-6`, leaves the roster alone, and sees 400 errors.

That roster feeds fallback models, a beta feature of the Messages API. The list is called `fallbacks`, spelled `Fallbacks` in Go and C#. When the request targets Claude Opus 5.6, the list may name only permitted fallback models, and one entry that isn't permitted can cause a 400 error.

The developer should compare each name in `Fallbacks` against the permitted fallback models for Claude Opus 5.6, then remove or replace any that don't qualify. This check applies no matter which model the assistant used before.